# Choosing an access control for a Claude Enterprise plugin, by goal

The first question is who owns the plugin. Organization-owned plugins use installation settings, which the Plugins API can change with the `write:plugins` scope. Member-owned plugins use shares, which it can only read.

**"Everyone must have it."** Set the organization-wide value to `required`: the plugin is installed and cannot be removed.

**"Install it, but let people opt out."** Use `auto_install`.

**"Let people ask for it."** Use `available`, which makes it installable on request.

**"Keep it out of sight."** Use `not_available`. These four are listed from most to least permissive and are carried in `installation_preference`.

**"Treat a whole marketplace alike."** Set the marketplace's default, reported in `default_installation_preference`, and give its plugins no organization-wide setting. A plugin freshly created through the API already has none, so it follows the default, or is `not_available` when no default exists. The plugin's `organization_installation_preference` shows the resulting value, and `organization_installation_preference_inherited: true` marks one that comes from the default. An organization-wide setting stops the inheritance, and removing it restores the default.

**"One department needs something different."** Add a setting for its role-based access control group; a plugin holds at most one per group. Members of groups with a setting get the most permissive of those groups' values instead of the organization-wide value, and everyone else keeps the organization-wide value. Deleting a group drops its settings from all plugins.

**"Open up a colleague's personal plugin."** Only its owner can do this, in claude.ai, by sharing with every member, a group, or named members. A listed share is not proof of access: if the organization has turned that kind of sharing off, the share remains in the list, gives no access while the setting is off, and carries no sign of it.